**I turned on "Sync automatically" for our git plugin marketplace, expecting plugins to start installing, and the installs stopped. Isn't that backwards?**

It looks backwards, but the switch controls the pin. In the in-app configuration window of Claude Desktop on 3P, version 20.24353.0 or later, switching **Sync automatically** off writes the newest commit into the entry's `ref`, which pins the git marketplace to that exact version. Switching it back on deletes the pin.

Some marketplaces, such as a public repository on a public code host, install automatically only while pinned and otherwise behave as `"available"`, where users install plugins themselves. For those, off starts the automatic installs and on halts them. Turn the switch off to get your installs back.